Nadia, a teaching-tools developer at a language school, is writing a backup script and needs to predict two things about her grading skill: what a downloaded archive will be called and which folder holds the skill's files once they are mounted. So far she has hard-coded her guesses.

Both answers come from one field. The Claude API's Create Skill Version endpoint (`POST /v1/skills/{skill_id}/versions`) returns a `SkillVersion` object whose `name` is the Skill's immutable kebab-case slug. That slug is also the top-level directory of the Skill's mounted files and the base name of a downloaded archive. If `name` comes back as `essay-grader`, the mounted files sit under a directory called `essay-grader`, and the archive uses the same base name. Nadia's script reads `name` from the response in place of her guesses.